When an organization switches off scheduled tasks in Claude Desktop, Cowork reminders stop arriving, with one exception. The exception shows up in the project's chat as a boxed message from Claude. To get one, your organization must run Claude Desktop with its own model provider and have the project coordinator on, so that projects have threads. Open the menu of the thread and set it there: the reminder that survives is the one created from a thread's menu.